Mem0 is a plugin listed on the Claude marketplace at claude.com/marketplace/plugins/mem0. Its tagline there reads "Persistent memory for AI agents & assistants". Connecting Mem0 to Claude gives an agent persistent memory across sessions, meaning that what is stored in one session remains available in later ones. The page offers an "Add to Claude" link.